Norwegian Bank Investment Management (NBIM), which manages Norway's sovereign wealth fund, deployed Claude for Enterprise to all 700 of its employees. Staff received it on laptops, phones and tablets. Anthropic's financial services guide to building autonomous AI agents presents this deployment as one component of a multi-layered AI strategy that NBIM centered on two things: organizational change management and technical integration.